An engineering manager at a publishing company is drawing up a chart of which Claude model his teams should reach for in which case. He wants one line per model. Anthropic's webinar on Claude Fable 5 and model orchestration patterns supplied such a summary when it described the Claude lineup as wider than it had ever been. In Anthropic's description, Fable 5 was for frontier reasoning and long-horizon agentic work, meaning tasks that an agent pursues over many steps. Opus 4.8 was for everyday complex tasks. Sonnet 5 was the workhorse default, and Haiku was for speed and scale. Following that description, his chart would list Sonnet 5 as the default and name the other three models beside the kinds of work that Anthropic assigned to them.